**Questions and Answers on Funnel's Data, Field and Forecast Tools for Claude**

**What does Funnel say its Claude plugin does?**
The listing for Funnel, a marketing analytics plugin in the Claude marketplace, says that it "brings all your marketing data, semantics, and business context to Claude in one trusted integration". Three things are promised there: the data, its semantics and the business context around it. The word "trusted" is the listing's own description.

**Which tools have "data" in their names?**
Two do: `prepare_data` and `query_data`. A related tool, `get_dimension_values`, is named for dimension values.

**Which tools refer to fields?**
There are three: `search_fields`, `mutate_fields` and `apply_field_mutation`. The second and third share the idea of mutation, meaning change, but they are listed as separate tools.

**Does the plugin have tools named for guides or for other tools?**
Yes. It includes `list_guides` and `search_tools`.

**What is available for forecasting?**
Funnel's plugin lists three forecast tools. `measurement_run_forecast_what_if` is named for what-if forecasts, `measurement_get_forecast_model_accuracy` for the accuracy of a forecast model, and `measurement_list_forecast_channels` for forecast channels.

**How do the forecast tool names differ from the data and field tool names?**
All three forecast tools begin with `measurement_` and contain the word "forecast". The data and field tools, such as `query_data` and `search_fields`, have no such prefix and start directly with a verb. The same is true of `list_guides` and `search_tools`.